**Q: A colleague told me the message type in the Claude Messages API has a system variant alongside the user and assistant ones. Is she right?**

She is. The type is called `MessageParam`, and it is a union of three types:

```
MessageParam = UserMessageParam or AssistantMessageParam or SystemMessageParam
```

Any `MessageParam` value is one of `UserMessageParam`, `AssistantMessageParam` or `SystemMessageParam`. If you have code that branches on the kind of `MessageParam` and covers only the user and assistant variants, it leaves out the third case, `SystemMessageParam`.